**`domain_error` and `unavailable_text` in a scaffolded commerce agent**

`domain_error` is defined on `BaseToolExecutor`, in `commerce-common/commerce_common/execution.py` of the anthropics/commerce-agents repository. It maps an exception raised by a backend method to what the model is told. When an exception is not mapped there, the model receives the executor's `unavailable_text` instead. This matters for agents generated by `/scaffold-commerce-agent`, a command in the commerce-builder plugin for Claude Code, because their backends begin with stubs for systems that are not yet wired, and each of those stubs carries a TODO.